The purchasing lead is one of the audiences in the routing table of notify-templates, a skill of the StockPilot inventory-agent workshop in anthropics/cwc-workshops. This person is reached by direct message (DM) or email, not through the channel. The table lists three triggers: a single purchase order above $25k, a deviation from the scored supplier, or consideration of a new supplier.